**Exiting, ending or locking a meeting in Zoom Client View**

Only the host can end a meeting in the Zoom Meeting SDK Web Client View, and the call for it on the `ZoomMtg` singleton is `endMeeting` with an empty object. Simply exiting is a separate operation, performed with `leaveMeeting`, which also takes `{}`. An app that wants the meeting locked passes `{ lock: true }` to `lockMeeting`.

```javascript
// End meeting (host only)
ZoomMtg.endMeeting({});

// Leave meeting
ZoomMtg.leaveMeeting({});

// Lock meeting
ZoomMtg.lockMeeting({ lock: true });
```